**Q: What order should I tear things down in when a Zoom Meeting SDK app on Linux exits?**

The Zoom plugin's Meeting SDK Linux reference (anthropics/knowledge-work-plugins) does it in three stages. It starts by calling `unSubscribe()` on the video and audio helpers. Next it destroys the auth, setting and meeting services that exist, setting each pointer to NULL afterward. `CleanUPSDK()` comes last.

```cpp
void CleanSDK() {
    if (videoHelper) videoHelper->unSubscribe();
    if (audioHelper) audioHelper->unSubscribe();
    
    if (m_pAuthService) {
        DestroyAuthService(m_pAuthService);
        m_pAuthService = NULL;
    }
    if (m_pSettingService) {
        DestroySettingService(m_pSettingService);
        m_pSettingService = NULL;
    }
    if (m_pMeetingService) {
        DestroyMeetingService(m_pMeetingService);
        m_pMeetingService = NULL;
    }
    
    CleanUPSDK();
}
```